**The headlines in my campaign brief read like a template. How do I make Claude Cowork sound like our brand?**

Point Claude at your style guide. Keep the brand guidelines file in the working folder, which is the folder on your computer that you gave Claude access to in the Claude desktop app, and include a line like this in your prompt:

```
Keep the voice consistent with our brand guidelines.
```

The phrase "consistent with our brand guidelines" directs Claude to that file, for example `brand-guidelines-2026.pdf`. Headlines and copy then come back in your brand's voice, not in the generic tone of a template.